**Q: What's the minimal Java setup for letting the SDK handle Claude's tool calls, with a cap on the number of rounds?**

Build a `BetaToolRunner`, the beta tool runner in Anthropic's Java SDK for the Claude API. It executes tools when Claude requests them and tracks the conversation. Two builders are nested: `ToolRunnerCreateParams` holds the first request in `initialMessageParams` and the loop bound in `maxIterations`, while the inner `MessageCreateParams` registers your tool through `addTool`. Here `getWeather` is a tool defined beforehand:

```java
BetaToolRunner runner = client.beta()
    .messages()
    .toolRunner(ToolRunnerCreateParams.builder()
        .initialMessageParams(MessageCreateParams.builder()
            .model(Model.CLAUDE_OPUS_5_6)
            .maxTokens(1024)
            .addUserMessage("What's the weather in San Francisco?")
            .addTool(getWeather)
            .build())
        .maxIterations(10L)
        .build());

for (BetaMessage message : runner) {
    // Read each response message here.
}
```

An enhanced `for` loop iterates the runner, and each pass yields one `BetaMessage`.